# Two engineers at the end of round five

Priya and Tomás are hill-climbing a Claude-powered support agent: each round changes the app and reruns a fixed eval that is divided into a train split, whose failures an analyzer reads, and a test split.

**Tomás:** Round five rewrote the escalation instructions. Train improved, test stayed where it was. Can I build round six on top of it?

**Priya:** No. That pattern means the edit overfit to the cases the analyzer read. Revert it, and come at the problem from another angle next round.

**Tomás:** And if train had dropped as well?

**Priya:** You would also revert, and you would do it before the next round starts so that nothing new gets stacked on a bad change.

**Tomás:** Rounds three and four scored the same. Which one counts?

**Priya:** Four. A tie goes to the later round.

**Tomás:** Round two still bothers me. It was meant to make the agent write to memory more often. The score moved, yet the memory-write column didn't.

**Priya:** That column exists for this situation. It is a leading indicator of whether the mechanism fired, kept apart from the score. When the score shifts and engagement stays put, the probable cause is noise or a harness artifact. We should have worked out which before adding round three.

**Tomás:** We're also near the budget, and I haven't tried restructuring the tool descriptions.

**Priya:** Every round closes by checking the stopping condition from the plan, but the budget is a guide, not a wall. With an obvious idea untried, or with the score still climbing, we say so and offer to extend instead of stopping cold.